**On-call runbook: what the logs say about token sign-in**

Use this runbook for a self-hosted Claude Managed Agents server that accepts tokens from an OpenID Connect (OIDC) identity provider. The provider is configured in an issuer entry under `auth.issuers` in the settings file.

**1. Confirm how the token is sent.** It belongs in this header, on any route that accepts the server API key (the server's shared key):

```
Authorization: Bearer <token>
```

**2. Know what success looks like.** Each request authenticated by a token produces a log line with `auth=oidc`, the issuer's `name`, and the caller's subject after `sub=`.

**3. For a `401`, search for `oidc token`.** The token failed a check, and the reason is in that log line. Two settings are worth comparing with the token itself. The entry's `issuer_url` must equal the `iss` claim, and the `aud` claim must carry a value listed in `audiences`, for example `api://cma-server`.

**4. For a `403`, search for `token holds no role`.** None of the token's groups matched a `roles` entry. Those entries map a group to `admin`, `developer`, or `user`, and the highest match is the one applied. Compare the caller's groups with the list.

**5. If the provider is Microsoft Entra ID, look for a missing claim.** Entra ID drops the `groups` claim for a person who belongs to many groups, and that person then matches nothing in `roles`. There are two remedies:

- Configure Entra ID to emit only the groups assigned to the application.
- Assign app roles to people in Entra ID and add `groups_claim: roles` to the issuer entry, so the server reads app roles in place of groups.